A community legal skill can be clean at v1.0 and poisoned at v1.1. The Claude for Legal README says a re-scan at update catches that case, complementing the review done on each install, which looks for hidden content, detects injection and checks structural trust. For auditing, an install log records each installed skill with its origin, license and review verdict. These protections come from the `legal-builder-hub` plugin.